Switching Claude models can start or stop prompt caching without any edit to the prompt. Moving from Claude Opus 4.8 to Claude Opus 5 drops the required prefix length from 1024 tokens to 512, so shorter prompts begin producing entries with the same code. In the other direction, a prompt of 3K tokens that Sonnet 4.6, Opus 4.8 and Opus 5 all cache gets skipped without an error on Haiku 4.5 and Opus 4.6. The reason is the minimum cacheable prefix, which doesn't follow generation order steadily.